About 1,500 lines of markdown, roughly 100KB, is the expected size of the first part of a trial protocol drafted with the clinical-trial-protocol skill from the anthropics/healthcare repository. That part holds a title page at the top and protocol Sections 1 through 6 after it. Claude is told to write it from scratch as a new file during Step 2, the Protocol Foundation subskill defined in `02-protocol-foundation.md`, and to save it as `waypoints/02_protocol_foundation.md`.